Priyanka runs Claude Code in auto mode on a long data-migration script. When she comes back from lunch, she sometimes finds that a command never ran, and she has been scrolling the transcript by hand to work out which ones were stopped.

A hook on the `PermissionDenied` event gives her a record. Hooks are handlers, such as shell commands, that Claude Code executes automatically at set points in a session. `PermissionDenied` runs when the auto mode classifier denies a tool call. It also runs for denials that come without a verdict, which happen when a safety check separate from auto mode refused the classifier's own request or when the classifier's response didn't parse. Besides logging denials, the event suits adjusting configuration or telling the model that it may retry the call.

```json
{
  "hooks": {
    "PermissionDenied": [
      {
        "hooks": [
          { "type": "command", "command": "/path/to/log-denial.sh" }
        ]
      }
    ]
  }
}
```